Coming from one-question, one-answer APIs, a developer of a genealogy app expects to send a surname, wait, and receive a finished family tree. Real users watch progress, spot a wrong great-aunt and chime in.

Claude Managed Agents models this as a session, a stateful interaction with an agent created at `/v1/sessions`. Its conversation is an event stream running in both directions. The client sends events in, such as `user.message` for a correction or `user.custom_tool_result` for a records lookup the app performed. The session produces events out, including `session.error` when something fails.

The app should read the stream continuously and send follow-ups to the same session. Events are accepted while it is `running` or `idle`, except that a session stopped with `requires_action` or `budget_reached` takes only events that settle work in progress; with async tools, one waiting on the client usually accepts `user.message` too.